Share-heavy sessions on a Mac are the target of one scenario in the Video SDK reference of the Zoom plugin for Claude. That scenario calls for a desktop-focused UX and arranges participants in a multi-pane layout with advanced controls. The plugin, which is partner-built and sits in anthropics/knowledge-work-plugins on GitHub, names this macOS scenario the pro desktop collaboration client.